The Cobrowse SDK "Get Started" reference is a document in the cobrowse-sdk skill of the Zoom plugin, which lives under `partner-built/zoom-plugin` in Anthropic's knowledge-work-plugins GitHub repository. Its path within the plugin is `skills/cobrowse-sdk/references/get-started-official.md`. The reference explains how to set up collaborative browsing on a website, and it walks through integrating the Zoom Cobrowse SDK for customer-initiated sessions, meaning sessions that the customer starts from the website.